The example intent taxonomy that Anthropic provides for Claude ticket routing splits some related topics across different user intents, the labels for what a customer wants. Software bug is listed under technical issue, but bug reports are listed under feedback. Urgent security issues fall within emergency support, while suspicious activity reports fall within security concerns.